**Q: How does the hosted shopping agent in commerce-agents remember things about a customer? Can it just write whatever it likes to memory?**

Three tools on the storefront-mcp-server in anthropics/commerce-agents handle this, and the one that writes is checked. `save_memory` is a write that is validated and filtered. `recall_memories` is a read. `get_preferences` is also a read, and it returns the customer's profile plus injected memory facts, so memory content reaches the agent through that call too. If you build the server with your own backend, `build_server` accepts a `memory_write_filter` and a `ShoppingAgentConfig`, which carries caps and memory settings.